**Self-test: are you ready to apply the EFS Terraform file?**

These questions concern the Terraform setup that creates an Amazon S3 bucket and KMS key for Enterprise Frontier Safeguards (EFS) on Claude Platform.

**1. Your file contains `o-xxxxxxxxxx`. Can you apply it?**
No. That placeholder for Anthropic's AWS organization ID marks the copy meant for reading. Deploy the one from the Claude Console, without edits.

**2. Can two buckets share a working directory?**
No. Each needs a directory holding only its file. You also need Terraform 1.5 or later, AWS provider 5.x or 6.x (6.75.0 at most), and credentials for the account that will own the bucket.

**3. `AWS_REGION` and the `region` variable agree, but the Console has another region. What happens?**
"Test setup" fails. Had those two disagreed, the apply itself would have stopped. Use the region in the Console's command, or us-east-1, Anthropic's recommendation, when none other is named.

**4. What stops an apply with nothing created?**
A region in GovCloud (US), China or another separate part of AWS does, and so does a bucket name taken in any account.

**5. Another company gave you the organization ID. What changes?**
You pass `-var "user_profile_id=<uprof_ ID>"` each time, unless it is written into your copy. Beforehand you send that company your AWS account ID, bucket name and region, and afterwards you report that you applied. It registers the bucket, presses "Test setup" and answers in place of the Console and Anthropic.

**6. Why does `user_profile_id` matter?**
It restricts the roles to Anthropic's calls for that one customer. An empty value admits calls for the entire organization, possibly including the company's other customers. A later apply missing the value stops without changes.